Contact details, lists of companies and people, and new matches from saved searches can all be reached without leaving a Claude conversation, according to one plugin's marketplace listing. The request is made in plain English: the user describes what they want to find, and can return to a saved search later to see what newly matches. The plugin offering this is Specter, for company discovery and research.